During a class debate, a seventh grader backs her position by saying she learned it last year, and her teacher is unsure whether to accept that. The grades 6–8 science structure of Anthropic's `k12-lesson-plan-creation` skill says evidence must come from the investigation, not prior knowledge: "I already knew that" is not scientific evidence. In the 15-minute Argumentation Discussion, students defend claims with data and must cite specific data points, not just patterns. The teacher facilitates argument rather than answer sharing and pushes explicitly toward the crosscutting concept (CCC): "What does your data tell us about [energy and matter / systems / cause and effect]?" When the teacher is confirmed to use the OpenSciEd curriculum, the class consensus model or tracking board is updated as part of the discussion.